**Q: What does the syllabus of Claude Academy's advanced MCP course look like? I want to know whether it gets as far as deployment.**

It does. "Model Context Protocol: Advanced topics" covers the technical implementation of Model Context Protocol (MCP) servers and clients, starting at basic message passing and ending at production deployment strategies. Three sections make up the course. "Core MCP features" teaches sampling for offloading AI costs to clients, progress notifications for a better user experience, and roots for safe file access. "Transports and communication" explores the JSON message protocol, the STDIO transport for local development, and StreamableHTTP, including when to give up features for scalability. "Assessment and next steps" comes last.